Sitting at her desk typing "now do the next step" into a chat window, a bioinformatician realizes that nothing moves when she leaves for a meeting. The Claude Academy course AI Fluency for Scientists (beta) describes this limit: in a chat you direct every step, so the AI saves time only while you are present. The remedy is taught in the part called "Learn to work agentically," which covers handing over a whole workflow and knowing whether the result can be trusted. She comes away with two things. One is a tested skill that does part of her work the way she would do it. The other is an agent that reports on her field every week.